A robotics company writes its internal tooling in Rust. An engineer wants a small utility that prints every member of the company's Anthropic organization, and needs to know what to add to the project and how to get beyond the first batch of names.

Membership is served by Claude Platform's Admin API, which manages the organization. The Rust SDK needs its `admin` feature enabled for this API:

```bash
cargo add anthropic --features admin
```

After that, the members request looks like this:

```rust
client.beta().organization().users().list(UserListParams::new().limit(10))
```

What the engineer appends decides how much comes back. Adding `.await` returns one page. Adding `.auto_pager()` auto-pages, fetching the later pages too, which is what a utility printing the full membership needs. The Admin API is in SDK releases from August 26, 2026 on.